The organization setting that turns off third-party analytics limits what Claude for M365, Anthropic's add-in for Office, sends for users signed in with a Claude account. It does not stop:

- a small set of usage events, which carry no conversation content, file contents, or file names
- feature-flag requests and the feature variants sent directly to Anthropic
- identifiers on model requests
- traces, logs, and metrics sent to Anthropic, other than crash log records
- session records sent to Sentry before the add-in has loaded the organization's settings

Those Sentry records count sessions and crashes, can include the user's account ID, and travel with the browser's user agent string.